A data analyst's export script joins a folder name and a file name carelessly, so one S3 object ends up named `reports//may.csv`. She asks Claude in Slack to delete that stray copy, and the real monthly report, `reports/may.csv`, disappears instead.

This comes from path rewriting in Claude Tag's federated agent access. When a cloud connection covers a request, Agent Proxy replaces the `Authorization` header with the connection's credential and also rewrites some paths (current behavior, may change). In a request's path, it changes both `reports//may.csv` and `reports/./may.csv` to `reports/may.csv`. The request can then read, overwrite, or delete `reports/may.csv` rather than the object that Claude named.

The same rewriting applies in Cloud Storage. The analyst should fix her script so that objects Claude works with in S3 or Cloud Storage have no repeated slashes in their names.